Traces for an Anthropic telemetry destination are posted to one of two addresses. If the destination has a full trace URL registered, the API uses it. Otherwise the API posts to the destination's top-level `endpoint_url` with `/v1/traces` added to the end. In the Anthropic Terraform provider, the `anthropic_telemetry_destination` data source shows the full URL, unchanged from registration, in `traces.endpoint_url`, and that field is `null` when none exists.